Diego runs a small consultancy and contributes to open source in his spare time. He has written a notebook for the Claude Cookbooks that makes several API calls, and he assumes the project's automated checks will run it from start to finish for him.

The contributing guide of the anthropics/claude-cookbooks repository sets a limit here. In its CI/CD, which runs on GitHub Actions, notebook execution testing is for maintainers, and external contributors get limited API testing to conserve resources. Diego is an external contributor.

He can test execution himself with nbconvert, an optional step that requires an API key. The guide's example is:

```bash
uv run jupyter nbconvert --to notebook \
  --execute skills/classification/guide.ipynb \
  --ExecutePreprocessor.kernel_name=python3 \
  --output test_output.ipynb
```

Diego swaps in the path to his own notebook, since the guide asks that notebooks run from top to bottom without errors.